For eligible Claude Enterprise organizations, tagging work in Claude with their own codes reached general availability, according to an entry that Anthropic posted in the Claude changelog. That release covers labeling projects, chats, and sessions and viewing most of their spend by tag. The changelog entry is titled "Project tags is now generally available," and Project tags is the name of the feature it announces.